The sector-overview skill in Anthropic's anthropics/financial-services repository examines Industry Structure during its Market Overview step. It asks whether the sector is fragmented or consolidated, using top 5 market share as the measure. It calls for a value chain map that shows where value accrues. It sorts business models into types (subscription, transaction, licensing, services) and considers barriers to entry of four kinds: capital, regulatory, technical and network effects.